Getting from enterprise value to equity value takes four adjustments: net debt, meaning debt minus cash, comes off; non-operating assets are added; minority interest and preferred stock are each deducted. An illustrative version looks like this:

```
Enterprise Value                 $5,069M
- Net Debt (Debt - Cash)         ($450M)
+ Non-operating Assets           $0M
- Minority Interest              $0M
- Preferred Stock                $0M
= Equity Value                   $4,619M
```

This is the bridge set out in the Task 3 valuation workflow of the initiating-coverage skill in Anthropic's financial-services GitHub repository.